Dana maintains a library catalog server and has just put it behind a login. Unauthenticated calls now get a bare `401` with no extra headers. Since that change, adding the server as a connector in the Claude desktop app ends in "Couldn't reach the MCP server."

Claude needs to be told where sign-in happens. An MCP server's `401` response can carry a `WWW-Authenticate` header with a `resource_metadata` pointer to its protected resource metadata. When that pointer is absent, Claude looks for protected resource metadata and authorization server metadata at the standard `/.well-known/` paths on the MCP server's origin. If those paths return `404` and Claude hasn't been pointed elsewhere, it can't locate the authorization server.

Dana has two routes: add the `WWW-Authenticate` header with `resource_metadata` to her `401` response, or serve the metadata at the `/.well-known/` paths on her origin.